A freelance brand designer knows that her HubSpot record for a client deal is behind. The real story sits in her inbox and calendar, and she wonders where an automated cleanup would look. The crm-autopilot skill in Anthropic's Small Business plugin has a worked cleanup example that gathers three things: the deal record, email threads from the last 14 days involving the deal's contacts, and calendar events from the same window.

Next comes resolving, which means working out which deal and which people are meant. In the example the user names the deal explicitly ("Acme Q2 Expansion"), so no deal resolution is needed. People on recent emails and meetings are then checked against the deal and HubSpot. Sarah Lin and Ben Rivera are on the deal, while Maria Chen is neither on the deal nor in HubSpot.